**Q: We run ADFS, and its tokens carry `upn` where I expected `email`. Do we have to change ADFS before the Claude apps gateway can see addresses?**

No, you can handle it in `gateway.yaml`. The `oidc.email_claim` setting names the id_token claim from which the Claude apps gateway reads the user's email. Its default is `email`, and some identity providers, ADFS among them, emit `upn` instead.

The field accepts three forms: a flat key such as `upn`, a JSON Pointer (a slash-separated path into the token), or a list of fallback keys. With a list, the gateway uses the first key that is present, so this example reads `email` when the token has it and `upn` otherwise:

```yaml
oidc:
  email_claim: [email, upn]
```